**Four mistaken beliefs about self-hosted sandboxes in Claude Managed Agents**

The corrections below apply to Claude Managed Agents, a beta on the Claude API and Claude Platform on AWS (header `managed-agents-2026-04-01`), when a spawn script or the SDK poller launches one self-hosted sandbox per session. A *work item* is the unit that a worker claims from the environment's queue.

**"Anthropic will mount my repository for me."** It won't. Self-hosted sandboxes receive no GitHub repositories and no files from Anthropic. Your spawn script or `--on-work` handler (the script that `ant beta:worker poll --on-work` calls) puts them there.

**"Whatever I set on the session arrives with the work item."** The session's ID arrives, and its `metadata` does not. If you stored a commit SHA in `metadata` when creating the session, you read it from the session itself.

**"Files can show up anywhere, whenever they're ready."** Session files belong in the working directory. Finish placing them ahead of the first tool run.

**"Exporting `ANTHROPIC_AUTH_TOKEN` everywhere is harmless."** That variable can hold an access token for a cURL request to the Claude API, such as one that creates a session. Workload Identity Federation is the mechanism by which a workload trades its identity token for such an access token. When `ANTHROPIC_AUTH_TOKEN` is set, it outranks your federation settings. Set it in the one shell where you run the cURL request and nowhere else.